Data handling for Claude Models on Google Cloud (Google managed) is governed by Google Cloud. Covered Models, a set that includes Claude Opus 5.6, carry a 30-day data retention requirement unless you qualify for zero data retention, which your account team can confirm. Claude Opus 5.6 meets the requirement through data sharing, a setting that gives Anthropic access to your prompts to that model and its responses. For any other Covered Model, open its page from Google Cloud's "Anthropic's Claude on Google Cloud models" documentation and follow the steps to enable it.